Issuing a new organization invite, looking one up by its `invite_id`, and listing the organization's invites are three separate calls in the Anthropic Rust SDK. A new invite comes from a POST to `/v1/organizations/invites`, a lookup is a GET on `/v1/organizations/invites/{invite_id}`, and the listing is a GET on `/v1/organizations/invites`. The methods that send them are `create`, `retrieve` and `list` on the beta resource `client.beta().organization().invites()`.

```text
create(InviteCreateParams)      -> BetaOrganizationInvite
retrieve(InviteRetrieveParams)  -> BetaOrganizationInvite
list(InviteListParams)          -> Page<BetaOrganizationInvite>
```